The token provider option for Idira Secure Workload Access (SWA) keeps the JWT-SVID, the short-lived JWT that carries a workload's SPIFFE ID, in memory. Rather than having spiffe-helper write the token to a file, the application hands the Anthropic SDK a function that gets the token from the SWA Agent, and the SDK exchanges it for a Claude API access token through Workload Identity Federation. Two limits apply: the function depends on a third-party SPIFFE library, and not every language offers the option.